**Code review: an error handler for Managed Agents sessions**

This Python function handles parsed events from `GET /v1/sessions/{session_id}/events` in the Claude API's beta Managed Agents sessions. It returns a label for the application's own use.

```python
def classify(event):
    if event["type"] != "session.error":
        return None
    return "request_failed_retry"
```

**Comment 1: billing errors cannot be retried away.** A `billing_error` means that the organization or workspace cannot make model requests, because credits ran out or a spend limit was reached. The same credentials will keep failing until the caller resolves the billing state.

**Comment 2: `tool_use_limit_reached_error` is not a failed request.** The turn stopped at one of two limits. One caps tool-use rounds, each being a model response that calls tools plus running those tools. The other caps consecutive responses that each request a single tool call and get cut off by the model's output or context limit before the call is complete, and none of those calls runs. Log `message`, which states the limit that applied.

**Comment 3: check the thread's state.** After this error or a `compaction_limit_reached_error`, the thread goes idle with `stop_reason: retries_exhausted`, a child thread then terminates, and the next `user.message` begins a new turn. With `async_tools` enabled the thread can remain `running` first. It can also go idle with `requires_action`, and not terminate, when a tool call still waits on the client.

```python
def classify(event):
    if event["type"] != "session.error":
        return None
    error = event["error"]
    if error["type"] == "billing_error":
        return "resolve_billing"
    if error["type"] in ("tool_use_limit_reached_error",
                         "compaction_limit_reached_error"):
        print(error["message"])
        return "turn_stopped_at_limit"
    return error["retry_status"]["type"]
```